Ten minutes after adding a new exchange account to her crypto tax software, a real estate agent sees totals on the screen and is about to forward them to her accountant. She hesitates, because she cannot tell whether all the data has arrived yet.

Her software is Summ, and the Summ connector on the Claude marketplace covers this check. The connector links a Summ account to an AI assistant, giving the assistant direct access so the user can ask questions in plain language. Among the things its listing says a user can ask for is to "Confirm an import has finished syncing before relying on the numbers." An import is transaction history being brought into Summ. The agent asks her assistant whether the import has finished syncing, and treats the totals as usable once that is confirmed.